**Q: What happens if I request an English lesson from `k12-lesson-plan-creation` without naming a book or passage?**

The skill, included with Claude for Teachers, tells Claude to choose the anchor text itself, the anchor text being the one the lesson is built around. The choice should suit the grade and the standard. Claude may select it from training knowledge or draw it from the lesson-materials call to the Learning Commons Knowledge Graph, described in `learning-commons-kg.md`. Whenever the selection is Claude's own, the skill's ELA reference requires it to be flagged in Section 1 as [suggested]. A text marked that way was picked by Claude and not specified by the teacher.